**My worker's debug logs contain whole conversations. Will Anthropic expire those?**

*We turned on verbose logging for our self-hosted Claude Managed Agents (beta) worker months ago and forgot about it. I assumed platform retention rules would eventually clean this up.*

They won't. Session content falls outside Anthropic's data lifecycle controls from the moment it reaches your worker, so Anthropic cannot enforce retention for it in your environment. Conversation content and tool outputs pass through the worker and stay with you, and Anthropic has no visibility into what the worker does with them after delivery.

Those logs are yours to handle. Decide whether to retain, redact or delete them according to your own policies, then apply that decision to the old logs and to the logging configuration.